# Why a Full content destination can export only metadata

A Claude API OpenTelemetry destination can be set to Full content, the mode that normally includes prompts and responses, and still deliver nothing beyond metadata. In the same traces, `user.id`, refusal categories, and batch requests' `custom_id` are missing, while spans from the Anthropic SDK in the application are unchanged. This is how destinations behave when the organization has a HIPAA or FERPA data-handling restriction with Anthropic, which applies regardless of the destination's content mode.